**Gaps in the Transcript record**

A request with no Transcript is a request that your team has no way to review afterward. In a Claude Platform workspace running the Enterprise Frontier Safeguards beta, such gaps arise whenever traffic is sent during a period when the Compliance API is off. Prevent them in two ways: confirm that the Compliance API is on before traffic begins, and keep it enabled from then on.